**Changing Claude Tag settings for a whole Slack workspace**

Channels inherit settings from their Slack workspace, so a workspace-level change reaches its channels through inheritance. In the Claude Tag API, a beta for organizations on a Claude Enterprise plan, that change is made with `POST /slack_workspaces/{id}`. To see which workspaces you have, call `GET /slack_workspaces`. To inspect what one workspace is currently set to, call `GET /slack_workspaces/{id}`. All three sit under the base `https://api.anthropic.com/v1/organizations/claude_tag`.